**So a caption comes in from the Zoom Video SDK on Windows. How do I pull out who spoke, what they said and when?**

Each caption arrives as an `ILiveTranscriptionMessageInfo*`. The live transcription example in the partner-built Zoom plugin (Anthropic's knowledge-work-plugins repository) gets the speaker from `getSpeaker()`, which returns an `IZoomVideoSDKUser*` whose name comes from `getUserName()`. The text comes from `getMessageContent()` as a `const zchar_t*`, and the time from `getTimeStamp()`. It null-checks the info, the speaker and the text before using them, storing values in `msg`, its `TranscriptionMessage` struct:

```cpp
if (!info) return;
TranscriptionMessage msg;
IZoomVideoSDKUser* speaker = info->getSpeaker();
if (speaker) {
    msg.speakerName = speaker->getUserName();
}
const zchar_t* text = info->getMessageContent();
if (text) {
    msg.text = text;
}
msg.timestamp = info->getTimeStamp();
```